The **Encryption key** setting is a workspace setting for Anthropic's customer-managed encryption keys (CMEK), and it exists only on a workspace that retains data. When a workspace doesn't show it, data retention is what needs to change. Select **Standard data retention** for that workspace first, which makes it a workspace that retains data.